**Why the `ui://` URI appears twice in `tools/list`**

A developer listing the tools of an MCP server that has an MCP App (interactive UI for a Claude conversation) may notice the same resource URI repeated in a tool's metadata:

```text
"_meta":{"ui":{"resourceUri":"ui://quickstart/dice"},"ui/resourceUri":"ui://quickstart/dice"}
```

The repetition is expected. The nested `ui.resourceUri` field points the host at the resource that renders the tool, and `ui/resourceUri` is a legacy flat key holding an identical value. Both are written by the MCP Apps SDK's JavaScript helper that registered the tool, `registerAppTool`, from the package `@modelcontextprotocol/ext-apps` (seen with version 1.7.5).